Before recommending a learning add-on to his engineers, team lead Daniel wants to know exactly which actions it makes available in Claude. Some of his people want whole courses, others want a single lecture or a lab.

The Udemy Business plugin for Claude provides five tools, named on its marketplace listing:

```
search_courses
search_learning_paths
search_lectures
search_labs
get_course_curriculum
```

Four of the five names begin with `search_`, and they point to four kinds of material: courses, learning paths, lectures and labs. The fifth, `get_course_curriculum`, is the only one that begins with `get_`, and its name refers to a course's curriculum.

Daniel can match these names to his team's requests: `search_courses` for whole courses, `search_lectures` for lectures and `search_labs` for labs. The Udemy Business plugin is added through "Add to Claude" at claude.com/marketplace/plugins/udemy-business.